A fantasy football assistant answers "who should I start this week?" by looking up stats, injury status, and matchups for every player on a roster. Each lookup is a separate tool call, so answers arrive slowly and the token bill climbs with roster size.

Programmatic tool calling on the Claude API targets this pattern. It allows Claude to call the developer's tools from within code execution, the sandbox where Claude runs code. For workflows that involve many tools, this reduces both latency and token usage. Here, the stats, injury, and matchup lookups would be called from code that Claude runs.

The feature launched in beta on November 24, 2025. As of February 17, 2026 it was available with no beta header, and the code execution tool dropped its own header requirement on the same date.